`resultType` is a string field of `ListToolsResult`, the result of the Model Context Protocol (MCP) `tools/list` method. It indicates what type of result the server sent, which lets the client decide how to parse the object. Servers implementing protocol version 2026-07-28 MUST include it, as in `"resultType": "complete"`. Earlier protocol versions do not have the field, so a client that receives a result without it from such a server MUST treat the missing value as `"complete"`.